**Planning notes: per-model rules for a C# model picker**

An internal tool lets users choose a Claude model from a dropdown and sends requests to the Claude API through the Anthropic C# SDK. The dropdown is filled from the Models API:

```csharp
var page = await client.Models.List();
await foreach (var m in page.Paginate()) { Console.WriteLine(m.ID); }
```

A saved choice can be looked up singly, as in `await client.Models.Retrieve("claude-opus-5-6")`. The request builder then applies three rules keyed on the selected ID.

**Prefill.** A prefill is an `AssistantMessageParam` at the end of the input. Fable 5/5.1/5.2, Mythos 5/5.1/5.2, Opus 4.6+, Sonnet 4.6+ and Claude Haiku 5.5 answer it with a 400. For these models the builder never appends one and uses structured outputs through `OutputConfig.Format` in its place.

**Default refusal fallback.** A refusal fallback lets a second model serve a declined request. The builder adds `Fallbacks = new Default()` and `Betas = ["server-side-fallback-2026-07-01"]` on the beta messages call for seven IDs: `claude-sonnet-5-5`, `claude-sonnet-5-6`, `claude-opus-5`, `claude-opus-5-5`, `claude-opus-5-6`, `claude-fable-5-1` and `claude-fable-5-2`. This beta is documented only for the Claude API and Claude Models on Google Cloud (Anthropic managed).

**Named fallback.** A second dropdown lets an administrator pick the fallback for the array form of the same beta parameter. It must be filtered for Sonnet:

| Requested model | Names the array may contain |
|---|---|
| `claude-sonnet-5-5` | `claude-sonnet-5` |
| `claude-sonnet-5-6` | `claude-sonnet-5-5`, `claude-sonnet-5` |